**Q: Our repo has a CLAUDE.md and a bunch of custom agents and commands. Will Claude see them in a cloud session?**

Yes. A Claude Code cloud session clones your repository, and these files arrive with the clone:

- `CLAUDE.md`
- `.claude/rules/`
- `.claude/skills/`
- `.claude/agents/`
- `.claude/commands/`

They have to be committed, since the session works from a fresh clone rather than from your local working copy.

A few kinds of session load less of the repository's configuration. A cloud thread in a project can skip skills, agents, and commands. PR Steward sessions and Approvals classifier runs load less as well. If an agent or command seems to be missing, check which kind of session you're in.